A senior associate is building a timeline for a contract dispute. The months before the termination should be full of emails, but the sales director's mailbox isn't accessible and only a handful of documents turn up. He doesn't want the hole quietly patched with material from the web.

The `/chronology` skill in Anthropic's litigation-legal plugin has a rule called "No silent supplement." When coverage for a period is thin, such as fewer documents than expected for a claimed time window, a custodian whose mailbox isn't accessible, or a production that hasn't landed, it tells Claude to report what was found and stop. Gaps are not to be filled from web search, public record search or model knowledge about the matter without asking. The stated reason: "A lawyer decides whether to accept lower-confidence sources; the skill does not decide for them."